**What estate-and-tax-brief hands each subagent**

The estate-and-tax-brief skill in Anthropic's Claude for Financial Advisors plugin specifies what Claude passes to each `claude-for-financial-advisors:source-extract` subagent, the helper that performs one data read. The handoff holds the household identity, the one system to query, the field schema, the time window where the read is time-bounded, and every tool name found for that system exactly as written. The reason is that a read calls only the tools it is given, by their exact names. Where one system serves two reads, as Wealth.com serves the estate plan and the tax look-back, each gets the whole list.